`native-tls` is a Cargo feature, an opt-in switch on the `anthropic` crate, that changes which TLS library the Anthropic Rust SDK (beta) relies on. TLS is the protocol that encrypts HTTPS connections. With `native-tls` turned on, the SDK uses the system's TLS library in place of rustls, the library it uses otherwise.

```bash
cargo add anthropic --features native-tls
```